**Q: I have a channel's ID from Slack but not its Claude Tag identifier. I think I can still find it through the list endpoint instead of paging through everything. Correct?**

Correct. List Slack Channels in Anthropic's beta API (`GET /v1/organizations/claude_tag/slack_channels`) normally lists the set-up channels of one Slack workspace. Pass `slack_channel_id` as well, and the request becomes a lookup of a single channel by its Slack identifiers. If the channel is set up for Claude Tag, `data` holds that channel. If it is not set up, `data` comes back empty. The `limit` and `page` parameters are ignored for this kind of lookup, so sending them changes nothing.